**Go, C# and Rust: getting the Anthropic SDK into the project**

*Backend dev, compiled languages only. I'm guessing it's one add-package command apiece to start on Claude Managed Agents?*

That holds for Go and C#, but Rust takes two commands.

```bash
# Go
go get github.com/anthropics/anthropic-sdk-go/v2

# C#
dotnet add package Anthropic

# Rust
cargo add anthropic
cargo add tokio --features macros,rt-multi-thread
```

Keep the `/v2` suffix on the Go module path. In C#, the package name is `Anthropic` with a capital A, whereas the Rust crate is lowercase `anthropic`. The second Rust command adds `tokio` with two features switched on, `macros` and `rt-multi-thread`. With the SDK installed, you can go on to create an agent, an environment and a session in Claude Managed Agents, which is a beta feature.